To get a feature that didn't appear in your first Claude Code session after installing or upgrading, open a second session on the same machine. Some features depend on flags that Claude Code downloads from Anthropic and stores on the machine, so they become available at the following launch. One condition applies: the earlier session must actually have fetched those flags. If it did, relaunching Claude Code is enough to make the flag-gated feature available.